The file `_state.json` does two jobs in an eval hill-climbing loop, the cycle of changing a Claude-powered app and rerunning a fixed eval. It carries the loop's state, such as `current_round` and `best`, and it configures the report through fields such as `metrics` and `perf_fields`. Nearly all of it is optional. The exception is the data split: `train_ids` and `test_ids` have to be present. A file with nothing else meets the requirement:

```json
{ "train_ids": ["case_01", "case_02"], "test_ids": ["case_03"] }
```